**License of the Anthropic Terraform provider**

The Anthropic Terraform provider, which manages an Anthropic organization and Claude Managed Agents resources as code, is licensed under the Apache License, Version 2.0. The license text is in the LICENSE file of the anthropics/terraform-provider-anthropic repository. There is one exception: any file whose header names another license is not covered by Apache 2.0. The repository's NOTICE file lists those files.